A climbing-gym finder app runs its text features on `claude-haiku-5-5` and one older job on `claude-opus-4-8`. Before adding an agent that reads gyms' schedule pages in a browser, the team wants to know whether either model must change.

Neither must. Both are among the fourteen models supported by the browser and computer toolsets, the beta classes in Anthropic's Python and TypeScript SDKs that let Claude operate a browser or desktop supplied by the developer:

- Haiku: `claude-haiku-5-5`
- Sonnet: `claude-sonnet-5-6`, `claude-sonnet-5-5`, `claude-sonnet-5`
- Opus: `claude-opus-5-6`, `claude-opus-5-5`, `claude-opus-5`, `claude-opus-4-8`
- Mythos: `claude-mythos-5-2`, `claude-mythos-5-1`, `claude-mythos-5`
- Fable: `claude-fable-5-2`, `claude-fable-5-1`, `claude-fable-5`

The chosen ID goes in the `model` parameter of the tool runner, the SDK helper that runs the agentic loop. Only one Haiku model is listed, and `claude-opus-4-8` is the only entry from before version 5.